**Giving Claude Cowork an existing framework**

Claude Cowork categorizes audit documents more accurately when the audit folder includes a framework the team already has. A control matrix, an audit checklist, or a framework mapping all serve this purpose. The user places the file in the folder that Claude has access to in the Claude desktop app, and Claude uses it as a guide when it assigns documents to categories.